Every Monday, the engineers at a small fitness app company find their priorities rearranged, because their product owner, Lena, reacts to each customer call and each competitor blog post. The team has started asking her which plan is the real one.

The roadmap-update skill in Anthropic's product-management plugin gives advice on avoiding what it calls roadmap whiplash. Two of its recommendations fit Lena's case. The first is not to change the roadmap for every piece of new information, and to have a threshold for change instead. The second is to batch roadmap updates at natural cadences, such as monthly or quarterly, unless something is truly urgent.

Lena can decide how significant a finding must be before it alters the plan, collect smaller signals for the monthly or quarterly update, and break the schedule only for a truly urgent matter.